Which library should a Python script use to draft property-tax appeal letters with Claude Opus 4.6 on Amazon Bedrock? Its author has read that a new default API version can cause 400 errors and wants to know whether every library is exposed.

Two routes lead to Bedrock's `bedrock-runtime` endpoint. One is Anthropic's client SDK. The other is an AWS SDK such as Boto3:

```bash
pip install "boto3>=1.28.59"
```

The default of API version `2026-10-21` belongs to the latest Anthropic SDK, and Claude models numbered 4.6 or lower don't support it on Bedrock. With Boto3, the author calls `InvokeModel` and puts `anthropic_version` into the request body personally, so Anthropic's SDK default never applies to those requests. On the Anthropic SDK route, the safeguard is a pinned version from before `2026-10-21`, installed with `pip install -U "anthropic[bedrock]<2"`.